The tl;dv connector for Claude reads meetings recorded by the tl;dv AI notetaker, and its listing suggests several requests that concern a single meeting. A user can ask Claude to pull a transcript, summarize the meeting and its action items, write formatted minutes, jump to the highlights, or draft a follow-up email. Sample prompts in the listing include "Get the transcript from yesterday's product sync.", "What were the action items from the Acme kickoff call?" and "Turn Monday's steering committee call into formatted minutes."